**Code review: a finance entry for a searchable Claude tool library**

The change adds a tool to a Python `TOOL_LIBRARY` modeled on the Claude Cookbook recipe "Tool search with embeddings" (November 24, 2025), whose demo list holds 8 definitions in two domains, Weather and Finance.

```python
{
    "name": "calculate_compound_interest",
    "description": "Calculate compound interest for investments over time",
    "input_schema": {
        "type": "object",
        "properties": {
            "principal": {"type": "number", "description": "Initial investment amount"},
            "rate": {"type": "number", "description": "Annual interest rate (as percentage)"},
            "years": {"type": "number", "description": "Number of years"},
            "frequency": {
                "type": "string",
                "enum": ["daily", "monthly", "quarterly", "annually"],
                "description": "Compounding frequency",
            },
        },
        "required": ["principal", "rate", "years"],
    },
}
```

**Structure: approved.** Every entry in the library has a `name`, a `description` and an `input_schema` of type `"object"` with `properties` and a `required` list. This one matches.

**Enum: approved.** `frequency` accepts a fixed set of four values, and a JSON Schema `enum` is how the library expresses that.

**Required list: consistent.** `frequency` stays optional. The sibling finance tools are `get_stock_price` (needs `ticker`, optional boolean `include_history`), `convert_currency` (needs `amount`, `from_currency` and `to_currency`) and `get_market_news` (needs `query`, optional `limit`).

**Searchability: one note.** Before embedding, the recipe's `tool_to_text` function builds newline-joined text from these templates:

```python
f"Tool: {tool['name']}"
f"Description: {tool['description']}"
f"{param_name} ({param_type}): {param_desc}"
```

The third template is applied to each property when `input_schema` has properties, and the entries are comma-joined after `Parameters: `. Names, types and descriptions reach the searchable text, but enum values do not, so `frequency` appears as `frequency (string): Compounding frequency`.